Text that shows up right behind a tool's output can look untrusted to a model trained to resist prompt injection through tool results. Two models with that training are Claude Sonnet 5.5 and Claude Haiku 5.5. In a Claude Messages API agent loop, either one might disregard a `role: "system"` message that immediately follows a `tool_result`. The words an end user typed mid-task therefore belong in a `text` block of the same `user` message on these two models.